# Student handout and teacher guide in k12-check-for-understanding: a comparison

The `k12-check-for-understanding` skill in Anthropic's GitHub repository anthropics/k12-teacher-skills builds a 1–3 item formative check for a math standard. Its reference file `references/output.md` tells Claude to deliver every check as two separate, self-contained `.html` files. One combined file is never allowed, and neither is markdown. Each filename carries a topic slug, a few lowercase hyphenated words such as `equivalent-fractions`.

| | Student file | Teacher file |
|---|---|---|
| Name | `cfu_[topic-slug]_student.html` | `cfu_[topic-slug]_teacher.html` |
| Items | Prompts and answer choices, or response space for constructed-response items | Each item repeated in full, with the correct answer |
| Other content | A name/date line | Meta block, focus and progression callouts, interpretation guide, what-to-look-for summary |
| Maximum width | 700px | 800px |
| Added style rules | Name line, response lines, print styles | Meta grid, tables, colored callouts |

The student file is printable and can be distributed as-is. It holds nothing beyond what the table lists, so it has no meta block, no correct-answer marker, no source label and no next-step language.

Both documents must render standalone. Their styles sit inline in a `<style>` block, and neither loads external CSS, fonts or scripts. They start from a shared base block that sets a Georgia serif font:

```css
body{font-family:Georgia,serif;margin:40px auto;padding:0 24px;color:#1a1a1a}
```

The student file then adds rules such as these:

```css
body{max-width:700px}
@media print{body{margin:0;padding:0 12px}}
```

The teacher file's own additions begin with a wider body and a background color:

```css
body{max-width:800px;background:#fafaf8}
```